**Could someone write out a full hillclimb `Metric` entry for an error score between 0 and 5, where zero is ideal?**

This entry goes in the `metrics` array of a `hillclimb/v2` `state.json`, the file the renderer turns into `report.html`:

```json
{ "id": "errors", "kind": "float", "scale": 5, "better": "lower" }
```

Two of those four fields are there to override defaults. `scale` is the upper bound of the raw score range, and a `"float"` metric gets 10 unless told otherwise, which is wrong for a score that tops out at 5. `better` falls back to `"higher"`, so an error score has to say `"lower"` for the report's delta colouring to point the right way. The `id` is the key that the scores are stored under in `scores{}`.